If requests to Claude Opus 4.8 on the Claude API show no thinking, check whether it was ever turned on. This model does not think unless you opt in, so a request with no thinking configuration gets none. The opt-in is adaptive thinking, which you enable by setting `thinking` with its `type` equal to `"adaptive"`:

```text
thinking: {type: "adaptive"}
```